Ingrid designs the screens of an internal admin panel and needs to know which rows a "channel details" card should display for a Slack channel where Claude is set up.

The example response of the beta Get Slack Channel endpoint for Claude Tag (`GET /v1/organizations/claude_tag/slack_channels/{id}` in the Claude API) gives her six settings to lay out:

```json
"settings": {
  "enabled": true,
  "environment_id": "environment_id",
  "guest_policy": { "type": "allow" },
  "instructions": "instructions",
  "model": "model",
  "reply_mode": { "type": "automatic" }
}
```

In that example, `enabled` is `true`, while `guest_policy` and `reply_mode` are objects with a `type` field, set to `"allow"` and `"automatic"`. Her card should also allow for blanks: without `include_inherited=true`, a setting that the channel does not set is null and is inherited.